A Go service at a courier company publishes a route-notes plugin. It made one call, logged one rate-limit error, and yet a new version appeared.

The SDK and the `ant` CLI retry failed requests by default. One call can send a Plugins API upload up to three times, and your code sees only the last response. A final `429`, or a `409` with no `error_code`, can therefore hide an earlier attempt that was stored. Check for it before resending.

For one request per call, set the retry count to `0` on the client that uploads. In Go, that is `option.WithMaxRetries()`. The setting is otherwise named `max_retries`, or `maxRetries` in TypeScript and PHP, `.maxRetries()` in Java and `MaxRetries` in C#. The CLI has no option that turns retries off, so uploads made with it always need the check.